**`IMeetingAudioCtrlEvent` in the Zoom Meeting SDK for Windows**

`IMeetingAudioCtrlEvent` is the audio event interface that the partner-built Zoom plugin's Windows Meeting SDK skill uses to demonstrate its controller pattern. A class named `MyAudioListener` derives from it and overrides `onUserAudioStatusChange(IList<IUserAudioStatus*>* lst)`, along with all other required methods. The listener is registered on the audio controller, `audioCtrl`, via `SetEvent`, and the feature is then exercised with a call like `MuteAudio(userId, true)`.

```cpp
class MyAudioListener : public IMeetingAudioCtrlEvent {
    void onUserAudioStatusChange(IList<IUserAudioStatus*>* lst) override {
        // React to audio events
    }
    // ... implement all required methods
};

audioCtrl->SetEvent(new MyAudioListener());
audioCtrl->MuteAudio(userId, true);
```